The model name is spelled correctly, yet a server-log analysis tool gets a 404 `not_found_error` from the Claude API each time it calls Claude Mythos 5.1. A teammate is about to switch on storage for the workspace to see if that helps.

It's better to wait. Claude Mythos 5.2, 5.1 and 5 are Covered Models, which require 30-day data retention unless the organization qualifies to use them with zero data retention. For these Mythos models, an unmet retention requirement shows up as a 404 rather than the 400 that other Covered Models return. A 404 can also mean that the organization doesn't have access to the model at all.

The first step is asking the Anthropic account team to confirm access, and retention is turned on only after that. Order matters, because 30-day retention for a workspace covers its requests to every model.